**Repeated request IDs in Claude Code permission relay**

A repeated request ID occurs when a permission prompt gets the same ID as an earlier prompt in the same Claude Code session. From then on, Claude Code drops every channel verdict carrying that ID, so a reply intended for one prompt can't approve the other. The prompt has to be answered at the terminal. IDs are five random letters, which makes a repeat rare. Channels, the MCP servers that relay these prompts, are in research preview, and Team and Enterprise organizations must explicitly enable them.